A machine learning engineer has been asked whether moving a product to a newer model can improve results before anyone rewrites a single instruction. She wants a measured example from a real company.

Fundamental Research Labs supplied one in Anthropic's case study of Shortcut, its AI-powered spreadsheet tool. The lab scores models out of 10 on its own benchmark of realistic, difficult Excel problems with verifiably correct answers. When Anthropic released Claude Opus 4.6 in February, the team swapped it in with no prompt changes, and Shortcut's benchmark accuracy rose from 7.29 to 8.08 out of 10. Two conditions matter when the engineer cites the result: the score comes from Fundamental Research Labs' own spreadsheet benchmark, and the prompts stayed the same through the swap to Opus 4.6.